**Source citations in financial analysis with Claude**

Source citations are references showing where the figures in an analysis came from. When accuracy is critical in a financial analysis with Claude, request them in your prompt. For instance, a prompt that asks Claude to retrieve a company's revenue and free cash flow can also ask it to cite the source of each number.